BoardWise, the read-only educational MCP server for licensed professionals facing state licensing-board matters, makes a statement about data handling in its Claude marketplace listing. The wording is: "No personal or case data is transmitted, stored, or sent to third parties." The claim covers two kinds of data, personal data and case data, and it comes from the plugin's listing.